**How to finish a revenue table and chart with openpyxl, following Anthropic's xlsx skill**

Anthropic's xlsx skill gives Claude explicit settings for number display and for new charts.

**1. Format each new formula cell.** Nothing infers a `number_format`, so each new formula needs its own, whether date, percentage or currency. Left unset, a date appears as `45337` and 30% appears as `0.3`.

**2. Apply the financial-model number conventions.** These hold unless the user says otherwise or the existing file already does something else. Currency is `$#,##0`, with the unit named in the header, as in `Revenue ($mm)`. Negatives go in parentheses and zeros render as `-`, in percentages too. Valuation multiples use `0.0x`, and years are text (`"2024"`, never `2,024`).

```python
sheet['B10'] = '=SUM(B2:B9)'
sheet['B10'].number_format = '$#,##0;($#,##0);-'
```

**3. Set the chart properties.** Every new chart gets square corners, and `.overlay = False` goes on its legend and on each title it was given. A chart with axes, meaning anything other than a pie or doughnut, also needs both `delete` flags turned off.

```python
chart.roundedCorners = False
chart.legend.overlay = False
chart.title.overlay = False          # if the chart was given a title
chart.x_axis.title.overlay = False   # likewise for each axis title given
chart.x_axis.delete = False          # not for pie or doughnut
chart.y_axis.delete = False
```

Without these lines, Excel may round the frame, draw the title or legend over the plot, or draw no axes.

**4. Handle a date axis.** A chart that uses a `DateAxis` needs one more line, or Excel may offer to repair the file:

```python
chart.y_axis.crossAx = 500
```